A data-migration agent written in Python has a 128,000-token allowance. Partway through, the developer's code swaps old messages for a short recap, and the removed messages had used 45,000 tokens. He needs Claude to keep pacing against what is really left.

On the Claude API, this allowance is a task budget, an advisory token countdown for an agentic loop. The server cannot remember spend from before client-side compaction, so he tracks it himself and supplies the difference in `remaining`:

```python
# Tokens spent before compaction, tracked client-side
tokens_spent_so_far = 45000

output_config = {
    "effort": "high",
    "task_budget": {
        "type": "tokens",
        "total": 128000,
        "remaining": 128000 - tokens_spent_so_far,
    },
}
```

Here `total` stays at 128000 and `remaining` works out to 83000. Because task budgets are in beta, the Python SDK call to `client.beta.messages.stream` also needs `betas=["task-budgets-2026-03-13"]` and a supported model such as `claude-opus-5-6`.